When a job on Claude Platform includes a large volume of work, one model can pass that bulk to cheaper models rather than process all of it itself. The delegating model is the orchestrator, and the lower-cost models that take on the bulk are the workers. This arrangement is the orchestrator-worker pattern, one of two common ways to combine a frontier model with a less expensive model so that the lower rate applies to most tokens.